**My code reads `id` from the delete-chat response. Still the right field?**

*Question:* Our script logs `id` after calling the Claude API's `DELETE /v1/compliance/apps/chats/{claude_chat_id}`. I noticed there's also a `claude_chat_id` in the reply. I've been assuming `id` is the main one and the other is some separate identifier. True?

**Answer:** No. In the response of the Delete chat compliance endpoint, `id` is deprecated and `claude_chat_id` is the field to use. They are not separate identifiers: `id` always has the same value as `claude_chat_id`, which is the ID of the deleted chat. For example, both hold `claude_chat_abc123` when that chat is removed. Change your script to read `claude_chat_id`, and the logged value will be identical.